The "Data Accuracy" checklist belongs to Task 4 (Chart Generation) of the initiating-coverage skill in the `anthropics/financial-services` repository. It asks that the data in each chart match its origin, meaning the financial model and the valuation. Charts need proper units and labels, such as $ millions or percentages, and an appropriate scale and range. Time periods must be consistent from one chart to another, and the calculations behind the charts must be verified.